Audit scope for Claude API costs has three components. The first is the code covered: the files or directories named in the request, or, if none are named, every place that calls the Claude API, including request builders, agent loops and batch jobs. The second is the set of traffic classes, meaning distinct workloads such as an interactive path and a nightly job. The third is the platform the code targets.